**Q: Claude just summarized a document in our Slack channel that I can't open with my own login. Is that a bug? I thought it was limited to my permissions.**

That can be expected behavior. The limit to your permissions applies to personal connectors, the tools on your own claude.ai account. Claude Tag connectors that an admin attached to the channel work differently: they use the account the admin set up for Claude in each service, and everyone in the channel gets the same access through them. If such a connector can open a document that your own account can't, Claude can still read it and summarize it in that channel when you ask. Admins are the ones who limit what a channel can reach.